A business owner may know something about a timesheet oddity that an assistant cannot see, so even an obvious-looking payroll anomaly should not be fixed without telling them. For the same reason, a missing clock-out, an unclear pay rate or an uncertain classification should be left unfilled, with the unknown hours listed by employee name and date. Claude follows these two rules, no guessing and no silent correction, under payroll-prep, a skill in the small-business plugin that Anthropic publishes in the anthropics/knowledge-work-plugins GitHub repository.